The internal Claude assistant at a pest-control franchise loads every packaged workflow for every employee. An accountant preparing a report sometimes gets a response shaped by the engineers' incident procedure, and the developer has been adding "only use this if" caveats by hand.

These workflows are Agent Skills, and each one's name and description competes for attention in the system prompt. Role-based bundles keep a user's active set focused: group Skills by organizational role, and include only those relevant to that role's daily workflows.

- **Finance:** report generation, data validation, audit preparation
- **Sales:** CRM operations, pipeline reporting, proposal generation
- **Engineering:** code review, deployment workflows, incident response

The developer sends the accountant's Claude API requests with the finance bundle alone. A single request supports at most 20 Skills, so a bundle must also fit within that limit.